**Retained turns after client-side compaction**

Retained turns are the recent turns that a product keeps verbatim after summarizing older history on the client. On Claude API models with preserved thinking, including Claude Mythos 5.1 and Claude Haiku 5.5, they are sent with their `thinking` and `redacted_thinking` blocks stripped, while text and tool calls stay. A rolling keep-last-N scheme pays this price at every compaction. The strip's cost can be compared with that of `drop_block`, the setting under which reasoning after an edit is lost and the request is still served.